**When Claude Code forwards a dialog to Remote Control or to my SDK app and nobody answers in time, it gets cancelled. Can I change that wait?**

Yes, with `dialogExpiry`. This Claude Code setting sets how long it waits for Remote Control or an SDK host to answer a forwarded dialog before it cancels the dialog.

Placement matters here, because the key's scope is user or managed only. Put it in your user settings at `~/.claude/settings.json`, or have your organization deploy it through managed settings. The project file `.claude/settings.json` and the local file `.claude/settings.local.json` aren't valid places for `dialogExpiry`.